**Question:** The test cases for our Claude API eval are in version control. The grading rubric lives in a shared doc that people edit as needed. Since the cases are what's being tested, isn't that sufficient?

**Answer:** The grader needs the same treatment. Scores from before and after a grader change are not comparable, so with a freely edited rubric you can't say whether a shift came from your app or from the scoring. Version the case set and the grader together, so that each result ties to one specific pair.

Reproducibility over time takes two further steps: pin the dependencies, and specify the environment that the eval runs in.